**Summing pounds with kilograms**

Adding quantities recorded in pounds to quantities recorded in kilograms gives a number that is not a real total, and the same holds for inches with millimetres or single items with boxes of twelve. Plant data gives no notice of these differences, so a skill should find the unit-of-measure column and flag any mismatch instead of summing quietly. Claude for Manufacturing, Anthropic's plugin, makes this a rule in "Absent is not zero, and stale is not current."